# Reference card: what a turn-scoped system message may carry

In the Claude Messages API, a `role: "system"` message with `clear_at: "next_user_message"` is turn-scoped: the model receives its text only until a later `user` message appears. The feature is in beta on the models that support mid-conversation system messages, such as `claude-opus-5-6`. The error samples below use index 3; a real error shows the index of the offending message.

| Part of the request | What is accepted | Error otherwise |
|---|---|---|
| Beta value | `mid-conversation-system-clear-at-2026-08-21` must be sent | `messages.3.clear_at: Extra inputs are not permitted` |
| Role | `system` only | `clear_at is only permitted on role 'system' messages` |
| Value of `clear_at` | `"next_user_message"` or `"never"` | `Input should be 'next_user_message' or 'never'` |
| `content` | A string, or one or more `text` blocks | `a turn-scoped system message supports text blocks only (clear_at: 'next_user_message')` |
| `output_config` | Not accepted | `output_config is not permitted on a turn-scoped system message (clear_at: 'next_user_message')` |
| `cache_control` on a block | Not accepted | `messages.3.content.0: cache_control is not permitted on a turn-scoped system message (clear_at: 'next_user_message')` |

**Where the beta value goes.** Most requests send it in the `anthropic-beta` header. The InvokeModel API on Amazon Bedrock (`bedrock-runtime`) reads it from the `anthropic_beta` array in the request body.

**Where rejected content goes.** A `tool_addition` block, a `tool_removal` block or an `output_config` setting draws a 400 error on a turn-scoped message. Each is sent in a separate `role: "system"` message that leaves `clear_at` out.

**Why a cache breakpoint is refused.** Once cleared, the message is absent from every cache key, so a breakpoint attached to it would have nothing to match. The top-level automatic caching field skips turn-scoped messages for its own breakpoint as well.